**`started_by_user` for initiators who have left**

`started_by_user`, the Compliance API field that names the human initiator of an agent-owned remote session, stays populated even when that initiator is no longer a member of an organization the key may read. In that case `email_address` is null while `id` remains set, which preserves attribution. A response from `GET /v1/compliance/apps/sessions/remote` therefore still ties the session, a Cowork session run in an Anthropic-managed cloud environment, to a specific user identifier.